**There's a little block at the top of Claude Code's system prompt that I didn't write. What is it, and will it hurt my prompt cache hits?**

That's the attribution block, which Claude Code prepends to the system prompt. It holds the client name, the client version, and a fingerprint derived from the conversation.

For first-party prompt caching it has no effect, on one condition: it must reach `api.anthropic.com` unchanged and as the first system block. In that case the endpoint removes it before processing the request. The condition matters when a gateway sits in the middle, because placing another system block ahead of it exposes the attribution block to the model and makes it part of the prompt cache key.